The bash tool and the text editor tool can be used together with Claude's computer use tool by listing them in the same `tools` array of the Claude API request. Custom tool definitions that you write yourself are added the same way, next to the `computer_toolset_20260801` entry. One limit applies to naming: the toolset entry can't be declared in a request that includes another tool named `computer`.